`Vertex\Client::fromEnvironment` creates the Anthropic PHP SDK's client for Claude on Google Vertex AI. The constructor of `Anthropic\Vertex\Client` is private, so this static method is used in its place, with the named arguments `region` and `projectId`. The client also depends on a package installed with `composer require google/auth`.

```php
use Anthropic\Vertex;

$client = Vertex\Client::fromEnvironment(
    region: 'global',
    projectId: 'my-project-id',
);
```